**`claude install` and `claude update`: consent prompt timing**

Claude Code 2.1.246 changed how these two commands handle a pending managed-settings consent prompt:

```bash
claude install
claude update
```

They defer the prompt to the next interactive session. In earlier versions, the prompt appeared in the middle of the command. The prompt is postponed rather than removed, so it is still pending after either command has run.